A small proxy sits in front of a news outlet's own authorization service (policy engine) and rejects calls whose `X-Cma-Extension-Interface` header isn't the version it expects. That service controls access to self-hosted Claude Managed Agents in place of the built-in roles, and the outlet is heading to release 0.20.0 on Kubernetes.

Two changes are needed before the servers are upgraded. In the new release's settings, which are `server.config` on Kubernetes, `auth.server/authorizer@v1` becomes `auth.server/authorizer@v2`. Release 0.20.0 doesn't start with `@v1`. The old release accepts only `@v1`, so its settings stay as they are.

Second, whichever component checks the `X-Cma-Extension-Interface` header, the service or its proxy, should accept both versions. The outlet's developer also adds 0.20.0's new action names to the service's rules beforehand, since a rule denying an old name doesn't deny the new one.